Before pointing anything at the real recipe-costing server, a bakery wholesaler's developer wants proof that a request starting outside the company network makes the whole trip in. So far she has only read container logs on the VM.

For an MCP tunnel on Claude Platform (research preview), the end-to-end check starts from Anthropic's side: call an upstream MCP server, meaning one of the servers listed under `routes` in the proxy config. Her Docker Compose deployment includes the sample MCP server, routed like this:

```yaml
routes:
  echo: http://hello-mcp:9000
```

The route name becomes a subdomain of the tunnel domain, so the URL to call is `https://echo.<your-tunnel-domain>/mcp`. The tunnel domain has the form `abcd1234.tunnel.anthropic.com`. The call can be made by attaching the server to a Managed Agent or to the Messages API.